**Q: Our Claude Code usage analytics went blank and nobody remembers touching anything. Would a deletion show up somewhere?**

Look in the Claude Compliance API activity feed for `claude_code_usage_data_deleted`. This activity records that all of the organization's Claude Code usage data was deleted from its usage analytics. It describes a deletion of the organization's whole data set rather than one user's data.

```
GET /v1/compliance/activities?activity_types[]=claude_code_usage_data_deleted
```

The record is short. `actor` is required and identifies who or what performed the deletion. The optional fields are `type`, `id`, `created_at`, `organization_id` and `organization_uuid`, with the last two nullable. It carries no count of deleted records.